**Worked example: a streaming warehouse agent with 40 strict tools on Claude Opus 5.6**

A team runs an agent on the Messages API with 40 custom tools and streamed responses. Strict tool use, enabled with `strict: true`, holds a tool's input to its schema. The team is migrating from Claude Opus 5.5.

**Can all 40 tools be strict?** Claude 5.5 and earlier models cap a request at 20 strict tools. Claude Opus 5.6 raises that to 256 and doesn't apply the limits on optional and union-type parameters. All 40 fit, provided each schema respects the other JSON Schema limitations.

**The first run disconnects.** The client gives up after 10 idle seconds. Claude Opus 5.6 streams schema-constrained output in larger pieces, and events can be up to 30 seconds apart. The team lifts the timeout above that gap.

**A call is cut off.** One stream begins a `move_pallet` call and finishes with an `error` event. No `content_block_stop` event arrived for the call, which marks it as unfinished. The agent neither executes it nor includes it in the next request.

**Deciding when to act.** The loop branches on the stop reason, the value that explains why the response ended:

- At `tool_use`, it runs the calls.
- At `end_turn`, it uses the JSON summary requested through structured outputs.
- At `schema_enforcement_failed`, it drops the response and retries, with a fixed limit on attempts.

**Reading values.** The old handler relied on field position. Claude Opus 5.6 can order a strict tool's input fields in any way, so the handler now looks up `pallet_id` by key, as it does for optional summary fields. It takes the summary from the final `text` block, since an earlier block might contain incomplete JSON.